Doubt about a diagnosis is no reason to withhold a safety warning, since a stored-energy hazard that is merely uncertain is still a safety implication. A feeling, on the other hand, is no ground for raising one. Both rules govern the `safety_flagged` field in `breakdown-diagnosis`, a skill in Anthropic's Claude for Manufacturing plugin. If the evidence matches no item on the skill's list of safety triggers, Claude is told to leave that field false and fill `safety_reason` with the words "none of the safety triggers shown".